A platform architect is asked to estimate what it takes to let an AI write and submit code changes. She assumes the model is the main piece and wants to know what else belongs on the list.

Sentry's experience, described in Anthropic's case study, names three more items. Sentry, a software monitoring platform, wanted to turn the root cause analysis from Seer, its AI debugging agent, into a finished pull request automatically. That meant running a coding agent, and running a coding agent meant building sandboxing, lifecycle management and an agent runtime. For a team focused on debugging, this was a significant detour.

Claude Managed Agents provided the secure agent runtime, sandboxing and lifecycle management that Sentry would otherwise have spent months building. The team put its energy into the debugging experience and the handoff between Seer's analysis and the Claude agent.